A developer at a publishing company, Tomás, maintains the scripts that fetch records of his colleagues' Claude use. He has been asked to add sessions run in the browser, and he wonders whether he must request a new credential first.

He can keep the one he has. To retrieve transcripts of Claude in Chrome sessions, which cover work done with Claude in the browser, an organization uses its existing Compliance Access Key, the credential for Anthropic's Compliance API. The scope, meaning the named permission, to use with that key is `read:compliance_user_data`. The transcripts come back from the Compliance API's local session endpoints.

Anthropic announced this on September 18, 2026, in beta for Claude Enterprise organizations. So Tomás confirms that his company is a Claude Enterprise organization, checks that the existing key has `read:compliance_user_data`, and calls the local session endpoints with it.